**Incomplete text from a paused response: worth saving**

Incomplete text is the output of a block that hadn't finished when a turn paused in Resumable Messages (Claude API beta, header `resumption-2026-10-08`). It appears in `incomplete_content`:

```json
"incomplete_content": [{ "type": "incomplete_text", "text": "An ind", "citations": null }]
```

A request that resumes with a token doesn't use it, because these items are for information only and aren't sent back in `messages`. The application should still save the text, as a safeguard for the case where the turn must be continued without a token.